**Switching model or effort does not refresh saved subtask results**

A developer who changes `MODEL = "claude-opus-5-6"` or `EFFORT = "xhigh"` in Anthropic's Python orchestration mode example for the Claude API might expect every subagent to run again. A prompt that already has a recorded result still gets that result, and deleting the journal (the JSON file of saved results) is what forces a fresh start. Rephrasing a prompt has the opposite effect: the lookup misses and a subagent is dispatched. Both behaviors follow from the journal key, which hashes the prompt string and nothing else:

```python
key = hashlib.sha256(prompt.encode()).hexdigest()
```